A fallback credit retry may include the partial response that the refused request produced. Fallback credit is the Claude Platform beta for retrying a refused request on another model, the fallback model, at a lower cache cost. With the partial response sent back, the fallback model writes only the rest of the answer, and server tools that had finished are not billed again. The partial response receives no discount: its tokens are charged as normal input.